Fast mode is a Claude Platform feature that delivers faster output from Claude Fable 5.2 (`claude-fable-5-2`). It applies to Messages API requests. The extra speed is billed at premium pricing. For comparison, the base price of Claude Fable 5.2 is $8 per million input tokens and $40 per million output tokens.